**Finding changes to groups in the compliance activity feed**

When an RBAC group loses all at once the projects or skills it had shares for in a single organization, the Claude Compliance API logs a bulk revocation: `group_project_shares_revoked` for projects and `group_skill_shares_revoked` for skills. An edit to a group, whether by an RBAC admin or SCIM provisioning, is `group_updated`. A new visibility policy is `group_visibility_updated`, someone looking at a group is `group_viewed`, and members taken out is `group_member_removed`. Each of these can be passed to the `activity_types[]` query parameter of `GET /v1/compliance/activities`, which cannot be combined with `exclude_activity_types[]`.